With multi-modal single-cell data, the modalities measured determine the model in the scvi-tools skill of Anthropic's bio-research plugin. RNA plus protein, as in CITE-seq, goes to totalVI, covered in `references/citeseq_totalvi.md`. RNA plus ATAC, called multiome, goes to MultiVI, covered in `references/multiome_multivi.md`. When only scATAC-seq is present, the skill's decision tree names PeakVI and the file `references/atac_peakvi.md`.